A data analyst pipes a session response through his usual command-line JSON tool to pull out an id, and the tool rejects the input. The server clearly answered, so he cannot see what is malformed.

The launch-your-agent skill's Claude Managed Agents reference explains it: session payloads embed the agent's `system` prompt with literal newlines and control characters, which jq rejects. It says to parse responses with Python instead, using a non-strict decoder. For readable errors, curl writes the body to a file and prints the HTTP status with `-o /tmp/resp.json -w '%{http_code}\n'`. Python then reads that file:

```bash
python3 -c "import json,sys; d=json.JSONDecoder(strict=False).decode(open('/tmp/resp.json').read()); print(d['id'])"
```

Setting `strict=False` is what lets the decoder accept those control characters, so the analyst gets his id.